The treasurer of a token project is preparing a board update and needs the headline picture of what the organization holds, along with anything odd in the list.

When she uploads a TRES balance export, the tres-report-analyzer skill in the TRES Finance plugin for Claude Code applies its balance checklist. It covers Asset Balances, Historical Balance Format, Asset Balances V2, Asset Balances - Archives and Balance Trends. The skill directs Claude to look at total portfolio value, top holdings by fiat value, any zero-balance or negative-balance entries, and unverified tokens or missing prices.

One item applies only to Balance Trends: the largest movers, meaning the entries with the biggest absolute change. If the treasurer wants her update to show what shifted most, the Balance Trends export is the one to upload, recognizable by its Previous Amount column.